Hours into a large refactor, a backend developer sees Claude Code switch to a different model, and soon afterwards the session seems to have far less room for her codebase than it did in the morning. She wants to know whether the two events are connected.

Claude Code 2.1.286 made the link visible. It improved two messages: the model fallback notice, shown when Claude Code falls back to another model, and the autocompact-thrashing error. Both now say when a fallback dropped the context window from 1M to 200K tokens.

On 2.1.286, she can therefore read either message for the answer. If the fallback cut her window from 1M tokens to 200K, the notice states it, and so does the autocompact-thrashing error if she hits it. The change is to what the messages report about the drop.